**The `registration_pending` error**

`registration_pending` is the `error_code` of an HTTP 503 from Create Plugin (`POST /v1/organizations/plugins`) in the Claude Plugins API, available to Claude Enterprise organizations. It means that the Plugin and its version were stored, with their IDs given in `details`, but are not yet usable in claude.ai. The create must not be retried, because the retry would return `plugin_name_taken`. Creating a version on the stored Plugin is the step that completes it.